A resume-writing assistant offers an "edit my earlier message" button, and it also has Claude condense long sessions while the job seeker keeps typing. The developer wonders whether the button can stay active at all times.

It can't while a summary is being built. With background compaction on the Claude API, in beta under the `compact-2026-09-04` header on select models, the history is append-only from the moment the compaction request is sent until its result is swapped in or it fails. New user and assistant turns go on the end. Nothing already in the history may be edited.

This fits how the swap works: the app records how many messages the request held and later drops exactly that many from the front, putting the returned compaction block in their place. The app should hold off applying edits while a compaction request is pending.